**Q: I already handle bad model names and rate limits in my Python Claude client. How do I log whatever else the server sends back without listing every status?**

Add `except anthropic.APIStatusError as e:` below your specific clauses. In the Anthropic Python SDK it then catches any other non-2xx HTTP response from `client.messages.create(...)`, and the details are in `e.status_code` and `e.message`.

It does not cover a network failure that happens before a response arrives. That case needs `anthropic.APIConnectionError`.

```python
try:
    msg = client.messages.create(...)
except anthropic.NotFoundError as e:
    ...
except anthropic.RateLimitError as e:
    ...
except anthropic.APIStatusError as e:
    print(e.status_code, e.message)
except anthropic.APIConnectionError as e:
    ...
```